**When I ask Claude Tag for stuck deals, isn't the list of names all I need? Asking about duration seems like padding.**

Keep the duration. In a stalled-deals prompt for Claude Tag in Slack, the part asking how long each deal has been in its stage is the actionable half, because aging tells you which deal to work first. The full prompt has both parts:

```text
@Claude which deals are stuck in stage 3, and how long has each been there?
```

The first clause identifies the deals stuck in stage 3, and the second asks for the time each has spent there. Post it in a channel with a Go-to-market connection such as Salesforce, HubSpot or Gong, which is required for pulling deal records.